A colleague told Lucía, a freelance data engineer, about slash commands that commit her work and open pull requests from Claude Code. She goes looking for setup steps and wonders what she has to install to get them.

Those commands, `/commit`, `/commit-push-pr` and `/clean_gone`, belong to Anthropic's Commit Commands Plugin. Its README keeps the installation notes to two sentences: "This plugin is included in the Claude Code repository. The commands are automatically available when using Claude Code."

By the README's account, then, she can type `/commit` in Claude Code after making changes. The tools that the commands depend on are a separate matter. Git must be installed and configured, her project must be a git repository with a remote, and `/commit-push-pr` needs the GitHub CLI (`gh`) installed and authenticated, along with a remote named `origin`.